**Q: `./my-plugin` works fine at startup in the TypeScript Agent SDK. Can I pass that same relative path to `addPlugins` later in the session?**

No. The `path` field of `SdkPluginConfig` points to the plugin directory, and the rule depends on when you load the plugin. When the session starts, a relative path such as `./my-plugin` resolves against the `cwd` option. When you load a plugin mid-session with `addPlugins`, the path must be absolute, as in this config:

```typescript
{ type: "local", path: "/absolute/path/to/plugin" }
```

An absolute path is also valid in the `plugins` list at startup, so that form works in both situations.